**Architecture decision record: keeping HTTP metadata in our Claude wrapper (Anthropic C# SDK)**

**Context.** Our internal wrapper calls the Claude API with `client.Messages.Create` and passes a `Message` to its callers. The operations dashboard now also wants the status code and response headers of each non-streaming call. One proposal was to drop the Anthropic C# SDK and write the HTTP calls by hand.

**Decision.** We keep the SDK and add `WithRawResponse`, a prefix that can go in front of any HTTP method call, whether the call is made on a client or on a service.

```csharp
using Anthropic;
using Anthropic.Models.Messages;

AnthropicClient client = new();

MessageCreateParams parameters = new()
{
    MaxTokens = 1024,
    Messages = [new UserMessageParam { Content = "Hello, Claude" }],
    Model = Model.ClaudeOpus5_6,
};

var response = await client.WithRawResponse.Messages.Create(parameters);
var statusCode = response.StatusCode;
var headers = response.Headers;
Message deserialized = await response.Deserialize();
```

**Reasons.**

- The prefix exists for exactly this need: reaching the status code, the headers or the raw body of a response.
- The dashboard's two values are plain properties, `StatusCode` and `Headers`. Code that wants the .NET `HttpResponseMessage` itself can read `RawMessage`.
- Callers see no change in type. For a non-streaming response, `await response.Deserialize()` returns the `Message` class from `Anthropic.Models.Messages`.
- The argument that typed SDKs block access to new API surface doesn't apply. The SDK's types target convenient use of the documented API, yet it also supports working with parts that are undocumented or not yet supported.

**Consequences.** The wrapper now awaits twice per call, once for the raw response and once for deserialization. This record covers non-streaming calls only, since `Deserialize()` is the method for those.